**To save calls, I keep each Claude tag key's `allow_any_value` in a config file, and I lowercase project IDs before sending them. Any problem with that?**

Both habits break the rules for code that calls the project tag endpoints, a beta part of the Claude Admin API.

Don't store `allow_any_value` between runs. An organization owner can switch a tag key between **Predefined values only** and **Any value** at any time, so your saved copy can go stale. Read the setting again on each run.

Stop lowercasing the IDs as well. A project ID is an opaque string, which means your code shouldn't interpret or reformat it. Send it unchanged in paths such as `/projects/{claude_project_id}/tags`.